`scope_id: session.id`, sent to `client.beta.files.list` together with `betas: ["managed-agents-2026-04-01"]`, narrows the listing to files associated with a single Claude Managed Agents session. Both the inputs you mounted and the outputs the agent produced are returned. Any entry whose `downloadable` field is false should be skipped. In the TypeScript SDK:

```typescript
const files = await client.beta.files.list({
  scope_id: session.id,
  betas: ["managed-agents-2026-04-01"],
});
for (const f of files.data) {
  if (!f.downloadable) continue;
  console.log(f.id);
}
```